`output_config` is a top-level key of a Claude Messages API request body, next to `model`, `max_tokens` and `messages`. For JSON outputs, the structured outputs feature that sets the response format, it holds `format`, which holds `type` and `schema`. This schema is an `object` whose `required` array names every property and whose `additionalProperties` is `false`.

```json
{
  "model": "claude-opus-5-6",
  "max_tokens": 1024,
  "messages": [
    {"role": "user", "content": "Extract the name and plan: John Smith is interested in our Enterprise plan."}
  ],
  "output_config": {
    "format": {
      "type": "json_schema",
      "schema": {
        "type": "object",
        "properties": {
          "name": {"type": "string"},
          "plan_interest": {"type": "string"}
        },
        "required": ["name", "plan_interest"],
        "additionalProperties": false
      }
    }
  }
}
```